The first time Graham, a retired surveyor, tried speaking with Claude, he picked the first voice offered without much thought. After a week of talking through family history research on his laptop, he would like to hear the alternatives.

Claude offers several voice options when a user first starts voice mode, its beta feature for spoken conversations on all plans, and the choice can be changed later. On the web and desktop, Graham does the following:

1. Go to Settings > General.
2. Scroll down to Voice settings.
3. Click an option to hear a preview, and click it again to stop the preview.
4. Select the preferred voice.

These steps apply to the web and desktop. In the mobile app, the voice is changed with the settings button shown while chatting in voice mode.